**Referring to the subagent tool: "Task" or "Agent"**

To block the subagent tool in a Claude Agent SDK agent written in Python, a developer lists it by name in the `disallowed_tools` option of `ClaudeAgentOptions`, and that name changed between versions. Releases of claude-agent-sdk earlier than 0.2 named the tool `"Task"`. From 0.2 on, it is named `"Agent"`, so code that keeps an agent to its MCP (Model Context Protocol) tools includes this string:

```python
ClaudeAgentOptions(
    disallowed_tools=["Bash", "Agent", "WebSearch", "WebFetch"],
)
```